Suppose a team wants to script its plugin housekeeping: list what exists, ship a new release from a pipeline, decide which version members get, restrict who can use a plugin, pull the files down for review, and vet a Git marketplace ahead of connecting it. All of that work goes through the Plugins API. The team should first confirm its organization type, because only Claude Enterprise organizations have the API. A Claude Platform (Claude Console) organization is excluded, as is any organization where HIPAA readiness is turned on.